A solo estate attorney named Miguel has never opened a terminal and has no wish to start. He would like to use Anthropic's legal plugins from an ordinary desktop application.

Claude Cowork, the desktop app, is the route for him. The plugins belong to Claude for Legal, published in the GitHub repository anthropics/claude-for-legal, and the repository's QUICKSTART.md gives three steps for installing them in Cowork:

1. Install Claude Desktop from claude.com/download.
2. Get access to Claude Cowork.
3. Follow the instructions in the video linked in QUICKSTART.md.

The Cowork instructions after step 2 are delivered by video, so Miguel needs QUICKSTART.md open to reach the link. The repository's README says the system prompt and skills are the same wherever the plugins run.